Hints for an escape room come from a Ruby tool on the game master's laptop, and its author keeps losing track of one letter while typing from memory: is it `Model` or `Models`? The Anthropic Ruby SDK quickstart uses both spellings, each for a different job. The singular `Anthropic::Model` holds the model constant, `Anthropic::Model::CLAUDE_OPUS_5_6`. The plural `Anthropic::Models` holds `Anthropic::Models::TextBlock`, the class for content blocks that carry text.

```ruby
require "anthropic"

client = Anthropic::Client.new

message = client.messages.create(
  model: Anthropic::Model::CLAUDE_OPUS_5_6,
  max_tokens: 1000,
  messages: [{role: "user", content: "Give a gentle hint for a lock whose code is hidden in a clock."}]
)

message.content.each do |block|
  puts block.text if block.is_a?(Anthropic::Models::TextBlock)
end
```

The singular name appears when sending the request to the Claude API. The plural one appears when reading the reply, in the `block.is_a?` check inside `message.content.each`.